# Worked Example: A Diligence Statement for a Competitive Analysis

An analyst has used Claude on a competitive landscape report covering five oncology therapeutics companies. The report needs an AI diligence statement, a disclosure of AI's role combined with the author's acceptance of responsibility. Drafting one with AI begins by describing the project and the specific tasks, since added detail produces a more precise and useful statement.

```
I need an AI diligence statement for a competitive landscape analysis.
I asked Claude to summarize five competitors' pipeline status, recent
clinical trial results, and strategic partnerships, using SEC filings,
press releases, and published trial data that I provided. I reviewed each
summary against the original documents, corrected two trial phase
mischaracterizations, added our team's strategic interpretation, and
restructured the competitive positioning section after conversations with
our BD team. Keep it concise but specific.
```

Parts of this prompt feed particular elements of the finished statement.

**Review and involvement.** This element explains how the author steered the work, gave the AI feedback and the right context, and verified the output. Here the analyst chose the documents and compared every summary with them. Other projects might cite cross-referenced statistics, claims fact-checked against primary sources, or a colleague's review.

**Changes.** The two corrections, the added interpretation, and the restructured section are places where the analyst's expertise revised, extended, or overrode AI-generated content. Readers see professional judgment most plainly here.

**Responsibility.** The statement should also affirm that the analyst stands behind the report, for example: "I take responsibility for the final analysis." With that accountability in place, the disclosure becomes a commitment.